The `permission` field of a List Connector RBAC Roles entry, in the beta Claude Connectors API for Claude Enterprise organizations, takes one of five values:

- `allow`: members need not approve each tool call.
- `ask`: members approve tool calls.
- `blocked`: the role does not grant the connector.
- `custom`: the role grants some of the connector's tools individually.
- `unknown`: the endpoint did not read the role's grants, which is not the same as `blocked`.